`onAuthorized` is the Zoom Apps SDK event that a Zoom app listens for once a user approves authorization inside the Zoom client. In the in-client OAuth example of the partner-built Zoom plugin (anthropics/knowledge-work-plugins, `zoom-apps-sdk` skill), this listener serves two paths. It fires after the initial `zoomSdk.authorize()` call, and the same listener fires after `zoomSdk.promptAuthorize()`, the re-authorization call. The example handles the event from re-authorization the same way as the initial one.

```javascript
await zoomSdk.promptAuthorize();

// Same onAuthorized listener fires
zoomSdk.addEventListener('onAuthorized', async (event) => {
  // Handle same as initial authorization
});
```